**Token exchange succeeds, then the Tunnels API returns 403. Claude Platform MCP tunnel setup. Cause?**

One of two things about your federation rule, the rule through which the setup component exchanges its OIDC JWT. Either the rule's scope doesn't include `workspace:manage_tunnels`, or the service account attached to the rule isn't a member of the workspace that the tunnel belongs to. Set the scope on the rule and add the service account to that workspace.

A `403` at this point is distinct from a failed exchange, where you would look at subject, audience, issuer, JWKS or lifetime. MCP tunnels on Claude Platform are in research preview.